**Accuracy levers for a single-question agent (Claude Managed Agents, beta)**

The accuracy levers are three changes made to the answering agent itself, for agents that take one question at a time. Supply the documents and tools that the agent needs. Instruct it in the `system` prompt to check its own work before it replies. Raise its effort above the model's default on the `model` field:

```python
model={"id": ..., "effort": ...}
```

With Claude Fable 5.2 and Claude Mythos 5.2, a level above `high` should be used only where a gain has been measured.